**Evals in the launch-your-agent workflow**

An eval case, in Anthropic's launch-your-agent skill for building on Claude Managed Agents, is a test input paired with an expected result or known-good artifact. The cases that come out of the founder interview are stored in `evals/`, and they are not all used at once. Case 1 serves as the input for the v0 run, the agent's first launch, while the others are held back.

Grading follows that first run. The skill has Claude read the grader's verdict and the outputs against two standards: the rubric, and the known-good answer for case 1. The next move is chosen through AskUserQuestion, exactly one thing is changed, and the run is kicked off again. The kind of change matters. Editing the rubric is free, whereas altering the system prompt or the tools produces a new agent version (v2).

The held-back cases come into play only after a version passes. At that point `run-evals.sh` fires them against the winning version as parallel background tasks, and the conversation with the founder carries on in the meantime.

Evals also shape the handover step, called "make it theirs". Results are recorded per agent version. If the agent runs on a schedule, it receives a deployment whose `initial_events` contain relative dates only, and a manual `run` is used to test it. The finalized Next directions, the plan for later versions, include the line "re-run evals before promoting any new agent version to the deployment".